**`inputRequests` and client capabilities**

`inputRequests`, the map of server requests inside an MCP `InputRequiredResult` (Multi Round-Trip Requests, 2026-07-28 specification), is limited by what the client supports. A server MUST NOT send input requests for which the client has not declared support in its capabilities. If a client does not declare `elicitation`, for example, the server MUST NOT include any `elicitation/create` requests in the field.